**Q: Is anyone in the MCP community working on middleware-style hooks for tool calls? I'm also curious about trust labels for tools, and servers that offer more than one flavor of themselves.**

All three ideas have Experimental repositories in the Model Context Protocol GitHub organization:

- `experimental-ext-interceptors` deals with intercepting, validating and transforming operations, for example tool calls and resource reads.
- `experimental-ext-tool-annotations` contains draft tool annotations covering action metadata and trust.
- `experimental-ext-variants` allows one server to expose several variants of itself, and the client picks among them.

Everything in an `experimental-ext-` repository is at the Experimental stage, so any part of these designs can change without notice or vanish. Pin to a tag or commit if you implement one of them.